**Q: How does Claude know when a Westlaw Deep Research run is finished?**

It polls, meaning it asks for the status repeatedly. The `cocounsel-legal:deep-research` skill in the CoCounsel Legal plugin tells Claude to make this call:

```
legal_research_check_deep_research_status(conversation_id)
```

Here `conversation_id` is the identifier returned when the research was started. Claude is to continue checking until the response's `is_terminal` field is true. The skill also sets a firm pacing rule: Claude must always run a Bash `sleep` between polls and must never call the status check back-to-back without sleeping. Bash is one of the skill's two allowed tools, alongside `mcp`.